Lena runs IT for a small architecture firm and needs to retire one old certificate on an MCP tunnel today. Writing a program for a single request seems excessive, and she has a terminal open.

One curl command to the Claude API's Tunnels API is enough. Archive Tunnel Certificate is a POST with an empty body, hence `Content-Length: 0`:

```bash
curl https://api.anthropic.com/v1/tunnels/$TUNNEL_ID/certificates/$CERTIFICATE_ID/archive \
    -X POST \
    -H 'Content-Length: 0' \
    -H 'anthropic-version: 2026-10-21' \
    -H 'anthropic-beta: mcp-tunnels-2026-06-22' \
    -H "Authorization: Bearer $ANTHROPIC_API_KEY"
```

She sets `TUNNEL_ID` to the `tnl_...` value, `CERTIFICATE_ID` to the `tcrt_...` value, and `ANTHROPIC_API_KEY` to her key. The beta header is required, and the Tunnels API is in research preview, so it may change without a deprecation period. If this is the tunnel's last non-archived certificate, the tunnel rejects MCP traffic until a new one is added.